**Q: I heard that removing Artifacts from someone's custom role wipes the projects they brought over from standalone Claude Design. Right?**

That's mistaken: nothing is deleted. Projects moved from standalone Claude Design live in Claude as artifacts, and on Enterprise plans with custom roles, the Artifacts permission governs what a person can do with them. If someone's role loses Artifacts after the move, they can still open their projects from a link, export them, and delete them.

What they lose is the ability to edit the projects, change sharing, or use Claude on them. Those limits last until their role has Artifacts again.